`Auto mode can't check actions in this session` begins the notice that a Code session shows in Claude Desktop 19.9903.1 or later on an LLM gateway, including a session on an SSH host. It appears after Claude Code's built-in safety check ends for all organizations, when the session would previously have switched from the model provider's review to that check. From then on, Code asks the user to approve actions that need a review, and each action waits for the answer. Where Auto mode block rules are set, Code refuses these actions instead, because only a safety check can apply the rules.